Scattered `print` statements surround every Claude call in a garden-planning chatbot, because its author wanted to see when requests go out. The Anthropic Python SDK can report that without the extra code.

The SDK logs through Python's standard library `logging` module, and the environment variable `ANTHROPIC_LOG` turns logging on. It takes one of two levels. At `info`, the SDK logs a line for each request, which covers what the `print` statements did. At `debug`, it also logs request bodies:

```bash
export ANTHROPIC_LOG=debug
```

The `debug` level needs care. Since request bodies are logged, the chatbot's prompts appear in the logs. Debug logs can include credentials too, so they must be kept private. For simply watching requests leave the app, the author sets `ANTHROPIC_LOG` to `info` and removes the prints.